Which customer situations does Anthropic's insurance chatbot example for the Claude API illustrate in its prompt? There are five. A small business owner's question about commercial insurance comes first, and Acme does not sell that product. A question about business hours follows. A shopper then asks what car insurance Acme offers, another customer wants to hear about electric car insurance, and the last one requests a quote. Each situation is written as a customer line with a model answer, and all five are collected in the Python constant `EXAMPLES`.